Imagine an agent that wrote a report as a Files API output on self-hosted Claude Managed Agents 0.20.0, just before the team decided to redeploy the previous release. The older release can't serve that report, so it has to be downloaded while 0.20.0 is still up, after new work has stopped and sessions have finished. Clients need a change too, once the downloads are done. The old release can refuse one of their betas, so they drop it: `self-hosted-files-2026-12-09`.